**A teammate told me the Ruby client for Claude won't work unless I pass the API key into the constructor every time. Is that so?**

Your teammate is mistaken. In the Anthropic SDK for Ruby, `Anthropic::Client.new` falls back to the `ANTHROPIC_API_KEY` environment variable when you leave out `api_key`. These two lines therefore use the same key:

```ruby
anthropic = Anthropic::Client.new(api_key: ENV["ANTHROPIC_API_KEY"])
anthropic = Anthropic::Client.new
```

The shorter form depends on your key being stored in an environment variable with exactly that name. The longer form appears in the SDK's getting-started example, where a comment marks the argument as the default that can be omitted.